**`test-local.sh` in the Claude Code base action**

`test-local.sh` is a script in the Claude Code base action, the GitHub Action in the `base-action` directory of anthropics/claude-code-action, that automates the local testing setup. It is run like this:

```bash
./test-local.sh
```

Local testing of the action uses the `act` tool, which runs GitHub Actions workflows locally. It also requires the `ANTHROPIC_API_KEY` environment variable to be set.